The **Anthropic managed** card in the Claude Console selects storage that Anthropic runs. A company offering Enterprise Frontier Safeguards (EFS) on Claude Platform meets it in the separate workspace for customers who aren't eligible for EFS, which has EFS off and Human Review on. In that workspace, every model that requires 30-day data retention needs this card.